**Telling a reviewer which MCP server a tool call targets (Rust)**

Someone asked to approve a paused MCP tool call can judge it better when the prompt shows the server along with the tool and its arguments. In the Rust SDK for Claude Managed Agents (beta), all three values are on the `AgentMcpToolUse` event: `mcp_server_name`, `name` and `input`. A rule written in code can use the same combined label to decide by server and tool together.

```rust
// call comes from an AgentMcpToolUse event
let label = format!("{}/{}", call.mcp_server_name, call.name);
println!("Approve {label} with input {}?", call.input);
```